**Q: Could another company's Claude users reach our server through our Claude Enterprise MCP tunnel? Also, our OAuth server is internal-only, so I was going to leave auth off.**

A tunnel serves only the organization that created it, so it won't serve another company. Leaving authentication off is still a mistake, because the tunnel doesn't authenticate callers. Each Model Context Protocol (MCP) server behind the tunnel should require authentication itself, and the recommended practice is to require OAuth.

Your internal-only authorization server doesn't block this. When the authorization server is private too, you can set up OAuth sign-in through the tunnel. Apply the requirement to every MCP server that has a route, since the tunnel won't check callers for any of them.